The `serve` setting under `console` controls whether a self-hosted Claude Managed Agents server serves its browser console, which it does by default. Set it to `false` in the YAML settings file, creating the `console` section when the file lacks one:

```yaml
console:
  serve: false
```

Restart your servers afterward. Only the console stops, and agents and sessions go on working through the API.